A consultant inherits a client's spreadsheet whose columns are headed "Wallet" and "Owner". A second file starts directly with data and has no headings at all. Neither will load into TRES Finance.

The tres-import-contacts skill in the TRES Finance plugin for Claude Code finds its columns by header name. It treats a file without a "Contact Address" column as unusable, and it reports which columns were found and which are expected. That covers the first file. If the first row has no recognizable column names, as in the second file, the skill tells the user the expected format and asks them to fix the file.

The expected headers are Contact Name, Contact Address and Contact Tag, matched case-insensitively and in any order. The consultant can rename the columns in the first file and add a header row to the second.